**Q: The Flai Google plugin shows "Verified" in the Claude marketplace. That means Anthropic built it, right?**

No. Flai Google, the free, open-source plugin for Google Analytics and Google Ads analysis, is made by FlaiData. "Verified" is its developer tier, a label in the Claude marketplace that concerns who the developer is. The marketplace defines it this way: "Verified plugins come from developers whose identity Anthropic has verified." So the tier on Flai Google tells you that Anthropic has verified the identity of the developer behind it. The definition speaks about the developer's identity, and authorship of the plugin stays with FlaiData.